**Q: I set `"enableArtifact": true` in my Claude Code settings, but artifacts are still off. Shouldn't my own file win?**

Not in three cases. Once artifacts, the pages Claude Code publishes to claude.ai, are turned off in any of these ways, no settings file turns them back on:

- in a file passed with `--settings`
- with the `CLAUDE_CODE_DISABLE_ARTIFACT` environment variable
- by your administrator in managed settings

Find which of the three applies to your session. Check whether you launch Claude Code with a `--settings` file that turns artifacts off, and whether `CLAUDE_CODE_DISABLE_ARTIFACT=1` is set in your environment. If managed settings are the cause, take it to your administrator, since editing your own settings won't change the result.